**Where the Checks Go: Four Skill Designs Compared**

Several patterns in Anthropic's "The Complete Guide to Building Skills for Claude" include checks, and they place them at different points in the work. MCP below means a connection to a service whose tools the skill calls.

| Design | Suited to | Where checking happens |
|---|---|---|
| Pattern 1, sequential workflow orchestration | Multi-step processes in a specific order | At each stage |
| Pattern 2, multi-MCP coordination | Workflows spanning multiple services | Before moving to the next phase |
| Pattern 3, iterative refinement | Output whose quality improves with iteration | After the draft, then again inside a loop |
| Payment-processing sample for Pattern 5, domain-specific intelligence | A skill that adds specialized knowledge | Before processing |

Alongside stage-by-stage validation, Pattern 1 relies on explicit step ordering, dependencies between steps, and rollback instructions for failures. Pattern 2 pairs its between-phase validation with clear phase separation, data passing between MCPs, and centralized error handling.

Pattern 3 calls for explicit quality criteria, iterative improvement, validation scripts, and knowing when to stop iterating. Its report-generation example writes an initial draft, runs a validation script as a quality check, and then fixes issues, regenerates affected sections and re-validates until a quality threshold is met. Finalization follows.

The payment-processing sample puts its check first. It consults sanctions lists, verifies jurisdiction allowances and assesses risk level, then processes the payment only if compliance passed. Otherwise it flags the transaction for review and creates a compliance case. An audit trail logs the compliance checks and records the processing decisions.